Security, quality and workflow are the three purposes by which hook shell scripts are sorted in a sample Claude Code plugin from Anthropic's anthropics/claude-plugins-official repository. Under `hooks/scripts/`, scan-secrets.sh belongs to `security/`, verify-tests.sh to `quality/` and notify-team.sh to `workflow/`, while the hook configuration stays in `hooks/hooks.json`. This arrangement comes from enterprise-devops, the plugin in the advanced example of plugin-dev's plugin-structure skill.